`allowed-tools` is a frontmatter field in the example Claude Code slash commands of the plugin-dev plugin's command-development skill, found in anthropics/claude-plugins-official. Its value is a comma-separated list of tools. Tools such as `Read` and `Grep` appear by name, while Bash is scoped to one command with a pattern like `Bash(git:*)`, `Bash(npm:*)`, `Bash(jest:*)` or `Bash(kubectl:*)`. Three lines from different examples show the forms:

```markdown
allowed-tools: Read, Grep
allowed-tools: Read, Bash(git:*)
allowed-tools: Bash(kubectl:*), Read
```